Falling classic project numbers in the Claude Enterprise Analytics API can mean that users are adopting the new projects experience, whose usage is counted separately. A classic project is a bundle of chats. A new-style project is a single ongoing conversation where Claude coordinates related work, opening a thread per task. A full picture takes two requests, and their results share no project IDs: `/v1/organizations/analytics/apps/chat/projects` for classic projects and `/v1/organizations/analytics/projects` for the new kind.